**GitHub repositories as session resources in Claude Managed Agents (Java SDK)**

Claude Managed Agents separates three objects: the agent, which holds the model, system prompt and tools; the environment, created separately and referenced by its ID; and the session, which references both. A GitHub repository enters this picture as a session resource. It is attached at the moment the session is created, through `client.beta().sessions().create(...)`, a call in the beta namespace of the Java SDK.

The class that describes the repository is `BetaManagedAgentsGitHubRepositoryResourceParams`, in the package `com.anthropic.models.beta.sessions`. Its builder takes three values. `.url(...)` names the repository, `.mountPath(...)` says where it is mounted, and `.authorizationToken(...)` supplies a GitHub token such as a `ghp_...` value.

```java
import com.anthropic.models.beta.sessions.BetaManagedAgentsGitHubRepositoryResourceParams;

var session = client.beta().sessions().create(SessionCreateParams.builder()
    .agent(agent.id())
    .environmentId(environment.id())
    .asyncTools(BetaManagedAgentsSessionAsyncToolsEnabledParams.builder().build())
    .addVaultId(vault.id())
    .addResource(BetaManagedAgentsGitHubRepositoryResourceParams.builder()
        .url("https://github.com/org/repo")
        .mountPath("/workspace/repo")
        .authorizationToken("ghp_your_github_token")
        .build())
    .build());
```

Here `agent`, `environment` and `vault` already exist, and the request refers to each by ID. Two credentials are involved, and they live in different places. A vault is a store for credentials, and in the GitHub integration it holds the GitHub MCP credential; `.addVaultId(vault.id())` attaches it to the session. The repository resource carries a GitHub token of its own, in `authorizationToken`. The result of this call is a session with `https://github.com/org/repo` mounted at `/workspace/repo`.